**Using `--load-subscribers` through mcpdo. Why don't the extra sessions show up in `connections/list`, and will the run unsubscribe my existing stream?**

They're not meant to appear there. On an mcpdo connection, `--load-connections`, `--load-churn` and `--load-subscribers` open their additional sessions inside the daemon, built from the connection's stored settings. They use stored credentials only, so connect before starting the run. The connection's own client always serves as the first session; the extras stay out of `connections/list` and are closed once the run is over.

Your stream is safe. If a running `resources/subscribe` stream has already subscribed the connection to the resource you pass to `--load-subscribe`, the run listens on it and leaves the subscription in place afterwards.